**Q: What counts as a "good" MCP server in Anthropic's mcp-builder guide? I assumed the score was basically how many tools it exposes.**

Tool count is not the measure that the guide gives. The mcp-builder skill, in Anthropic's anthropics/skills repository, states its standard in the overview: "The quality of an MCP server is measured by how well it enables LLMs to accomplish real-world tasks."

An MCP (Model Context Protocol) server lets an LLM interact with external services through tools, so the skill judges the server by what the model can get done with it. The skill does favor comprehensive API coverage when a builder is uncertain about design, but its stated measure of quality is the LLM's ability to accomplish real-world tasks.